Amara, a security manager at a publishing house, wants to color a laptop green on her status board whenever Claude Desktop logs that the sensor install in its virtual machine (VM) succeeded. The label she has in mind is "protected."

That label claims too much. Claude Desktop's EDR (endpoint detection and response) install events are a report from the VM, not proof that a sensor is protecting a device. A `lam_vm_edr_extension_install_completed` event means only that the package's `install.sh` exited 0 at that start. It says nothing about what the script did or whether the sensor still runs. The VM also reports most event attributes about itself, and root in the VM can report anything.

An accurate label for Amara's board is "install script exited 0 at last reported start, according to the VM."